**I thought the metadata server URL was the only way to get the Google token that Claude API federation needs. I'd rather stay in the gcloud CLI.**

The gcloud CLI works too. This command prints a Google identity token suitable for Claude API Workload Identity Federation:

```bash
gcloud auth print-identity-token \
  --audiences="https://api.anthropic.com" \
  --include-email
```

The `--audiences` flag sets the token's audience, which should be the one you register with Anthropic. Keep `--include-email` so the token contains the `email` claim, the readable service account address; your federation rule should match on both `email` and `sub`. The command is an alternative to the metadata request that uses `audience=https://api.anthropic.com&format=full`.